**Q: Apart from IAM sharing rules, which Google Cloud org constraints could trip up the Enterprise Frontier Safeguards bucket? I'd like to check them all before applying anything.**

Five constraints cover keys, location and object deletion. Customer-owned storage for Enterprise Frontier Safeguards (EFS, in beta) needs them set as follows:

- `constraints/cloudkms.allowedProtectionLevels` has to allow `HSM`, the level of the Cloud KMS key that encrypts the bucket.
- `constraints/gcp.resourceLocations` has to allow the bucket's region.
- `constraints/storage.softDeletePolicySeconds` has to allow 0.
- `constraints/gcp.restrictCmekCryptoKeyProjects` has to allow the project.
- `constraints/storage.retentionPolicySeconds` must not apply to the project.

The last differs from the others: the setup needs it absent from the project, with no particular value to allow. Also review any VPC Service Controls perimeter, IP filtering and IAM deny policies.